An event planner asked Claude to draft a venue comparison and stepped into a meeting. The draft picked a favorite, used casual language, and dwelt on catering, while the executive reading it cares about cost.

When delegating to Claude Tag, the request should state what matters in a good response. Useful priorities include the audience, the level of polish, what to avoid, and which decisions should come back to the requester. Claude will meet choices the planner never anticipated, and these priorities steer its judgment at those points. A revised request might read:

```
@Claude compare the three venues for our finance director. Keep it polished and lead with cost. Skip the catering detail, and bring the final recommendation back to me.
```